Four Opus models, three Fable, three Mythos, two Sonnet and one Haiku accept a `role: "system"` entry partway through a Messages API conversation. The Opus models are `claude-opus-5-6`, `claude-opus-5-5`, `claude-opus-5` and `claude-opus-4-8`. Fable contributes `claude-fable-5-2`, `claude-fable-5-1` and `claude-fable-5`, and Mythos contributes `claude-mythos-5-2`, `claude-mythos-5-1` and `claude-mythos-5`. The rest are `claude-sonnet-5-6`, `claude-sonnet-5-5` and `claude-haiku-5-5`. An application on an unsupported model either migrates or keeps its instructions in the top-level `system` field. This list defines support for mid-conversation system messages and also for the tool-changes beta.